**We're moving to Claude Platform on AWS and I figured our invite and member-management automation would carry over. Will it?**

It won't. Member and invite endpoints aren't in the Admin API subset on Claude Platform on AWS. Only these are available:

- **Workspaces:** create, get, list, update and archive on `/v1/organizations/workspaces`.
- **External keys**, for customer-managed encryption keys (CMEK): register, get, list, update and delete on `/v1/organizations/external_keys`. A key is validated when you attach it to a workspace.
- **Telemetry destinations.**
- **Compliance settings**, which read and change the Compliance API setting: get and update on `/v1/organizations/compliance_settings`.
- **Usage and Cost Analytics API** (beta): `/v1/organizations/analytics/usage` and `/v1/organizations/analytics/cost`.

Send these calls to the platform's base URL with the platform's credentials.